**Retrying a Claude Code watch that is waiting on an error**

An immediate retry is possible when a `/ship` or `/steward` watch (Claude's follow-up on your pull request in Claude Code) is held up: you send Claude a message. That message carries a side effect, since the limits on the watch can be lifted for that turn. If the cause was a failed sign-in or failed access, find the error higher up in the session and resolve it first. The watch reports this state with `is waiting. Claude's last turn` or `is still waiting on an error`.